Forced status messages, produced by scaffolding such as "After every 3 tool calls, summarize progress," are a candidate for removal when an agent moves to Claude Sonnet 5. Such scaffolding makes a model pause at fixed intervals to tell the user where things stand. Claude Sonnet 5 supplies regular, higher-quality updates to the user across long agentic traces on its own, so it is worth running the agent without the rule and seeing how the updates look.